`Financial_Model` has capitals and an underscore, and `anthropic-helper` contains a reserved word, so neither is a valid name for an Agent Skill on the Claude API; `financial-model` is. Names allow lowercase letters, numbers and hyphens up to 64 characters, and `claude` is reserved as well. The accompanying description must say something, in 1,024 characters or fewer. XML tags are barred from both. These values are the `name` and `description` fields of the YAML frontmatter in `SKILL.md`.